A restaurant group's HR lead is building a Claude add-on for onboarding her own managers. A colleague told her such add-ons can name tools generically so that other companies can adapt them, and she wonders whether Claude will raise the subject.

That technique uses `~~` placeholders, such as `~~project tracker` in place of a product name. The create-cowork-plugin skill for Claude Cowork, in Anthropic's knowledge-work-plugins repository, instructs Claude: "Do not use or ask about this pattern by default." Placeholders are to be introduced only if the user explicitly says they want people outside their organization to use the plugin.

Claude may mention the option if it seems the user wants to distribute the plugin externally, but the skill says not to ask about it proactively with AskUserQuestion, which it uses for putting questions to the user. Her internal plugin gets no placeholders unless she states that outsiders will use it.